**Pairing session: a first week with `ant`**

Mara, new to the team, was scripting beta Claude Managed Agents resources with Anthropic's `ant` CLI. Theo sat in.

**Mara:** My research agent has to look things up online. Which flag does that?

**Theo:** Give `ant beta:agents create` the built-in toolset with both web tools on:

```sh
--tool '{type: agent_toolset_20260401, default_config: {permission_policy: {type: auto}}, configs: [{name: web_fetch, enabled: true}, {name: web_search, enabled: true}]}'
```

If an agent has no reason to use the web, flip `enabled` to false for `web_fetch` and `web_search` alike.

**Mara:** And to confirm what now exists?

**Theo:** Project a few fields with a GJSON path and ask for JSON Lines, which gives one small object per agent:

```sh
ant beta:agents list --transform '{id,name,model}' --format jsonl
```

**Mara:** Next I planned to pipe my generator script straight into `ant`.

**Theo:** Avoid both `cmd | ant ...` and `ant ... < <(cmd)`. `ant` makes one check of stdin and waits 10 ms at most. If your script hasn't written anything by then, stdin goes unread.

**Mara:** But our vault script uses a pipe.

```sh
printf '%s' "$body" | ant beta:vaults:credentials create ...
```

**Theo:** That's the deliberate exception. Normally you'd hand over a captured body with a here-string, `<<<"$body"`, but the shell can store a here-string in a temp file. The required `auth` field on that command holds a secret, so we use `printf`. If `ant` happens to miss that body, it stops there and sends nothing.